**Memo to finance: how Claude API costs are bounded each month**

You asked what stops our Claude API bill from growing without limit, and what happens to the product if we reach that boundary.

Anthropic applies two kinds of limits to mitigate misuse and manage capacity. Rate limits restrict how many requests our organization can make over a defined period, and engineering handles those. Spend limits set the maximum monthly cost we can incur, which is the part relevant to budgeting.

The size of our limits follows our usage tier. Placement on a tier is automatic and depends on usage history and account standing. As we use the API we may move to a higher tier over time, so the cap you record today may change.

The current monthly spend cap appears under Spend limits in the Claude Console, at `platform.claude.com/spending/spend-limits`. The same place lets us set a spend limit of our own, which cannot exceed the cap of our current tier.

Reaching the tier's cap pauses API usage. The pause lasts until 00:00 UTC on the first day of the next month, unless we request a higher limit sooner, and moving to a higher tier restores access. The reset follows UTC and calendar months, so a cap reached on the 20th could leave the product without the API for more than a week if we take no action.

For forecasting, please treat all of these limits as maximum allowed usage. They are not guaranteed minimums of service. Anthropic intends them to reduce unintentional overspend and to distribute resources fairly among users.